**I'm writing a type for the memory stores that the Bedrock list call returns. Which fields does each one have?**

Each item in the `data` array of the Claude API's beta List Memory Stores (Amazon Bedrock) response has eight fields: `type` (always `"memory_store"`), `id`, `name` (a human-readable name for the store), `created_at`, `updated_at`, `archived_at`, `created_by_me` and `resource_arn`. Here is an example item:

```json
{
  "id": "memstore_01Wf3kQ8tZxB2mVr7HcJ4aNd",
  "archived_at": null,
  "created_at": "2026-03-15T10:00:00Z",
  "created_by_me": true,
  "name": "User Preferences",
  "resource_arn": null,
  "type": "memory_store",
  "updated_at": "2026-03-15T10:00:00Z"
}
```

Make `archived_at` and `resource_arn` nullable strings. `created_by_me` is a boolean, and the three timestamps use the date-time format.